A freelance wedding photographer has just been hired for a ceremony on another continent, and he has to put a travel figure in his quote. He wants current fares and room options to base it on, and he wants to narrow them down while he plans the trip in Claude.

According to its Claude marketplace listing, the lastminute.com integration provides access to real-time flight and hotel data directly through Claude. Real-time data is what suits his case, since his quote depends on present prices. The listing also promises instant price comparisons, flexible filters and intelligent recommendations, and it describes the flight, dynamic package (flight + hotel) and hotel search as "powered by lastminute.com". These are the listing's own claims about the integration.

The photographer can get it from claude.com/marketplace/plugins/lastminute-com by choosing "Add to Claude" on that page.